**Q: Surely marketed anti-PD-L1 antibodies like atezolizumab and durvalumab sail through the Binder Gauntlet screen?**

In the back-test they scored near zero. Anthropic's Binder Gauntlet skill reports "all three", the mean ipSAE interface confidence from two ESMFold2 configurations and Protenix, and three known PD-L1 binders came out like non-binders on it. Atezolizumab's variable region (Fv), made single-chain, scored 0.05 in heavy–linker–light order and 0.07 in light–linker–heavy order. Durvalumab's Fv scored 0.08 and 0.01 in the same orders. The single-domain antibody KN035 scored 0.10. The back-tests page reads these misses as a patchy blind spot of the screen for antibody-loop interfaces, and not as news about the antibodies.